**Briefing: questions about the Zoom plugin's meeting-and-events guide**

*What is the document?* "Retrieve Meeting Details and Subscribe to Events" is a use-case guide in the general skill of the Zoom plugin. The plugin is partner-built, made for Claude, and published in the GitHub repository anthropics/knowledge-work-plugins.

*Why does it cover more than one method?* In Zoom, "subscribe to events" carries multiple meanings, and the guide says each needs its own combination of skills. It therefore goes through the ways of retrieving meeting details and subscribing to events.

*How many methods are there?* Five. Two run on the server side (webhooks over HTTP, and WebSockets). The others are client-side SDK events, real-time media events and Reports API polling.

*What do they share?* The `zoom-rest-api` skill appears in every pattern. Reports API polling stops there, while the other four continue into a second skill.

*Which pattern avoids exposing an endpoint?* Pattern 2, server-side WebSockets, is the one listed for low-latency events and no exposed endpoint. It runs `zoom-rest-api` → `zoom-websockets`.

*Does anything deliver events for just one meeting?* Two mechanisms are meeting-specific, according to the guide. The Zoom Meeting SDK supplies events only for the meeting that has been joined. RTMS, used for real-time media events, supplies events and media only for a specific meeting.